**Where to look for text, comments and images in a Word archive**

After a .docx file has been unpacked, each kind of content has its own place. An embedded image or other media file turns up in the `word/media/` folder. A comment is referenced from the main document but stored in `word/comments.xml`. The body of the document itself is in `word/document.xml`. Anthropic's docx skill, included with the resume-generator demo in claude-agent-sdk-demos, gives Claude this map for working with raw XML.